`customer-bucket-setup-gcs.tf` is the Terraform file that builds a Google Cloud bucket for customer-owned storage in Enterprise Frontier Safeguards (beta), and what it creates should stay as it is. Altering it can lose data or end Anthropic's access to the bucket. Among the changes to avoid:

- Adding a lifecycle rule that deletes objects.
- Turning off versioning.
- Changing or removing the file's rules, roles, grants, or labels.
- Turning on soft delete, a retention policy, object retention, a default hold, or Requester Pays.